A recipe website is about to have Claude tag thousands of dishes by cuisine in an overnight bulk job. Its developer keeps a short architecture note for each integration and reaches the line asking whether the data is stored, and for how long.

For the Message Batches API, Claude Platform's feature for asynchronous processing of many Messages API requests, the answer is that data is retained for 29 days. Asynchronous processing requires storage, so the feature is not eligible for zero data retention (ZDR), the arrangement under which data is not kept.

The developer records "Message Batches API: not ZDR eligible, 29-day retention." The same number matters in practice for the tagging job, since batch results can be downloaded for 29 days after the batch is created.